Instructions already stored on a Claude Tag channel can vanish the first time Terraform applies a resource that omits them, and the plan's warning won't show the text you're about to lose. A channel is exposed this way when it is already set up. A workspace resource's first apply clears omitted settings every time. To view and keep the stored values, import the channel or workspace beforehand. Claude Tag's API is beta and restricted to Claude Enterprise organizations.